**`supports1m` and the smaller skill scanning limits**

`supports1m` is a setting on `inferenceModels` entries in Claude Desktop on third-party (3P). Setting it to `false` on each Claude Opus 5.5 and Claude Sonnet 5.5 entry keeps skill scanning's limits at 100 KB per text file and 400 KB of text per skill, and has plugins scanned in parts under 400 KB. This helps when a provider rejects requests over 200K tokens. Do the same on each Claude Opus 5.6 and Claude Sonnet 5.6 entry before computers update to 19.56994.0 or later. Users' sessions and the model picker behave as if the entry didn't set `supports1m`.